**Q: If a message reaches Claude while it's in the middle of searching files, can my TypeScript Agent SDK code tell that the search was cut short?**

Look at `stoppedByMessage`. Both search tools carry this optional field: it appears on `GlobOutput`, the result of the `Glob` tool that matches file paths, and on `GrepOutput`, the result of the `Grep` search tool. It is `true` when a message sent to Claude stopped the search, which means the results may be incomplete.

The field requires Claude Code v2.1.354 or later. The SDK version tracks the bundled Claude Code version, so you need an SDK release with the same patch number or later.

```typescript
function wasStopped(out: { stoppedByMessage?: boolean }) {
  return out.stoppedByMessage === true;
}
```